Anthropic's Building Effective AI Agents guide includes a decision framework for choosing an agent architecture, which weighs the control a team needs, the complexity of the problem, resource constraints and the need for domain expertise. The guide describes this framework as giving clear starting points. It adds that production systems often evolve into hybrid architectures, meaning designs that combine multiple patterns strategically. Understanding these combinations, the guide says, prevents architectural dead ends and enables systematic scaling.